A freelance medical biller works for several small clinics and owns a licensed code book, but she has not connected any lookup tool for physician service codes. She wonders whether Claude can still help with an office visit note.

The procedure-coding skill in Anthropic's anthropics/healthcare repository has a fallback for CPT codes, the five-digit and ####F codes for physician services, procedures and quality measures. When no CPT lookup connector is available, the skill tells Claude to propose CPT codes from its knowledge of the current code set. Claude must also state that those codes are pending verification against the user's licensed CPT reference. The reason is licensing: CPT descriptors are AMA-licensed and not bundled with the skill.

The biller would check each proposed code against her own reference. The fallback covers CPT only, since the README says the skill will not propose HCPCS Level II codes from memory.